# How to work through mutuality, definition and carveouts with nda-review

The first three checks in the nda-review skill of Anthropic's commercial-legal plugin are mutuality, the definition of Confidential Information, and carveouts. Each is measured against the team's playbook in `~/.claude/plugins/config/claude-for-legal/commercial-legal/CLAUDE.md`.

**1. Establish the direction of disclosure.** Determine whether the NDA is mutual or unilateral, the latter meaning that one party discloses while the other only receives. Since the skill accepts that a one-way NDA suits some situations, Claude is told not to jump to RED (stop, talk to legal first) or to exit. If the playbook doesn't cover one-way NDAs in this context, it is to run the skill's one-way questionnaire and surface the result for a human. The answers and the playbook position together settle GREEN, YELLOW or RED. A fact pattern on which the playbook has no position is flagged YELLOW, the bucket for items needing a lawyer's eyes, with the answers shown to the approver.

**2. Read the definition.** Look at whether protection extends only to marked material or to everything disclosed, what the marking requirements are, and what window applies for confirming oral disclosures. Silence in the playbook on any of these points means Claude should ask.

**3. Compare the carveouts.** These exceptions typically number five:

- information that is or becomes public, other than through breach
- information the receiving party already had
- information independently developed without reference to the confidential information
- information received from a third party without restriction
- information required to be disclosed by law or court order, with notice to the discloser where legally permitted

The playbook determines which of them the team requires, which variations in wording it accepts, and how a missing one is handled.